`awsAuthRefresh` and `awsCredentialExport` are two Claude Code settings that run your own command to supply credentials for Amazon Bedrock, and the choice between them depends on where the credentials end up. `awsAuthRefresh` is for a refresh flow that writes to the `.aws` directory, such as `aws sso login`. `awsCredentialExport` is for a flow that prints the credentials instead.